The whole studio is closing for a two-week holiday, and Marcus, its technical director, wants the automated crash report to go quiet until January without losing the setup. The report is produced by the Sentry triage quickstart in `anthropics/claude-quickstarts`, which uses a Claude Managed Agents deployment to start sessions on a cron schedule.

The operation he wants is `pause`. As the quickstart's `skill.md` describes it, `pause` stops future scheduled triggers. Sessions already in flight keep running, and manual runs still work while the deployment is paused.

In January he resumes it:

```bash
ant beta:deployments unpause --deployment-id $CLAUDE_DEPLOYMENT_ID
```

`unpause` picks up from the next occurrence. Missed runs are not backfilled, so the holiday mornings produce no reports. Marcus should not use `archive` for a break like this, because `archive` is terminal.